**Q: When a rep pushes a contact out of Common Room, I figure the roi-attribution skill counts every destination, CRM exports included. Is that how it works?**

Not by default. The Common Room roi-attribution skill counts sequences only, unless the user says otherwise.

It tells destinations apart by name. Sequence destinations are named `addTo…Sequence`. Names like `exportTo…` and `create…Prospect` are CRM or record creation, and they are often sent alongside the sequence.

To see which destination names a workspace uses, the skill queries `actions` by `["sepDestination"]` with `repMetrics: ["recordsAddedToSep"]` in `commonroom_query_analytics`. If you want exports or record creation counted too, tell it so.